Omega Point makes two statements about data handling and certification in its Claude marketplace listing. The first reads "Omega Point never trains models on your data." The second reads "SOC 2 Type II certified." Both are the company's own claims, published with the description of the connector that lets Claude run Omega Point's risk and performance analytics over a user's portfolio.